`anthropic-sdk-rust` is the repository for Anthropic's Rust SDK, located at `https://github.com/anthropics/anthropic-sdk-rust`. For Claude Managed Agents, which the SDK supports in beta, agents are reached in method form:

```rust
client.beta().agents()
```

Managed Agents types in Rust carry names matching `BetaManagedAgents*`. The repository documents the SDK's method signatures in a file called `api.md`.